**How to start using the Brightcove MCP server with Claude**

The Brightcove MCP server connects Claude to your Brightcove account so that you can handle your video content through plain-language requests. These steps follow the requirements in its Claude marketplace listing.

1. **Check the client.** You need an MCP client, the application that connects to the server, and it must support remote servers with OAuth.

2. **Check the account.** A Brightcove account is required, and the MCP server has to be enabled on it.

3. **Sign in.** The server uses OAuth 2.0 for sign-in. Every action afterward runs under the permissions of your Brightcove account.

4. **Learn the two kinds of tools.** A tool is an operation that the server exposes to the assistant, and there are roughly 460 of them across the Brightcove platform. The listing says that read-only tools run immediately. Tools that change or delete data are marked as destructive, so your assistant asks for confirmation before it runs them.

5. **Look through the tool names.** The listed tools include one for accounts, `accounts_list_user_accounts`, and a family whose names begin with `ad_insights_`. Among those are `ad_insights_get_key_metrics`, `ad_insights_get_attention_index`, `ad_insights_get_ad_placement_rate`, `ad_insights_get_impact_chart` and `ad_insights_list_milestones`.

6. **Make a request.** Describe what you want in ordinary words. When the request needs a tool that changes or deletes data, expect a confirmation prompt before that tool runs.